Choosing a supervision model, gating consequential actions and settling ethics preconditions are decisions that belong to a law school clinic's supervising attorney. The clinic operates under a student practice rule, which demands oversight from someone authorised to practise in its jurisdiction: a licensed attorney, solicitor, barrister or other authorised legal professional. To route those decisions to the right person, the `cold-start-interview` skill in Anthropic's `legal-clinic` plugin (repository anthropics/claude-for-legal) asks a role question first. A yes is saved with the attorney's name and jurisdiction in the `## Who's using this` part of the plugin config.